Before uploading a package of hive-inspection instructions, a beekeeping-log developer reviews its header. The identifier reads `Claude_Hive Notes`, and the summary line has been left blank.

The package is a custom Agent Skill, and the header is the YAML frontmatter of its `SKILL.md` file. Both fields break Claude Platform's requirements.

The `name` can be at most 64 characters and may use only lowercase letters, numbers and hyphens. XML tags are not allowed, nor are the reserved words `anthropic` and `claude`. The draft fails on its capitals, underscore, space and reserved word. The `description` cannot be empty, is capped at 1,024 characters and also may not contain XML tags. A version that satisfies both sets of rules:

```yaml
---
name: hive-notes
description: Turns hive inspection observations into a structured log entry.
---
```